Lena already hit one download error while installing Claude on a minimal Ubuntu image with no reachable mirror, so she told `apt` to skip recommended packages. The install stopped again with the same `Failed to fetch` message, and she wonders whether the file is broken.

She was installing the offline Linux package of Claude Desktop on third-party (3P) with:

```bash
sudo apt install --no-install-recommends ./claude-desktop-offline.deb
```

The `.deb` doesn't include the system packages that the app uses. If this command still stops with `Failed to fetch`, Claude Desktop needs the package that the message names. Lena reads the name from the error, installs that package on the device first, and then installs Claude Desktop. She also has to add what the command skips before anyone starts work: the packages for tasks, the sandbox and SSH remote sessions, and `gnome-keyring` unless the device has KDE Plasma.